**My report generator hands me a byte array. Will Claude's Java upload builder take it?** *Every example I've seen uses `Paths.get(...)`, so I assumed the Files API only reads from disk. Some of my other documents arrive as streams, too.*

It will take both. In the Claude Java SDK, the `.file(...)` method on `FileUploadParams.builder()` accepts three kinds of input: a `java.nio.file.Path` (what `Paths.get(...)` gives you), an `InputStream`, or a `byte[]`. For your generated report, pass the array directly:

```java
FileMetadata meta = client.files().upload(
    FileUploadParams.builder()
        .file(reportBytes)  // a byte[]
        .build());
```

For the streamed documents, hand the `InputStream` to the same `.file(...)` method. Calling the Files API through `client.files()` like this takes no beta header and requires SDK 2.56.0 or later.